**Q: Cyber Verification Program member here. Do we have to give that up to use EFS?**

You don't. Enterprise Frontier Safeguards (EFS), which is in beta on Claude Platform, can be combined with the Cyber Verification Program, so an organization can have both.

That compatibility doesn't extend to everything, though. Some Anthropic access programs can't be combined with EFS. If any of your company's organizations take part in other programs, tell your Anthropic account team or Anthropic support which programs those are. List the programs for each of your organizations, including ones other than the organization where you intend to run EFS.